**Q: Validation of my Claude Code mod fails with `hello-tabs.count is not declared`. But I defined it with `atom` at the top of my module, so isn't that a declaration?**

Not the one the validator wants. `atom` names a `$.state` value and sets its default in code, but every `$.state` value also has to appear in the mod's type declaration file, or `claude plugin validate` fails with that kind of message. Add `count` under the plugin's name in `hello-tabs/types/index.d.ts`:

```typescript
declare module 'claude-code' {
  interface PluginState {
    'hello-tabs': {
      count: number
    }
  }
}
```

The manifest's `types` field should point to this file, as in `"types": "./types/index.d.ts"`. Do the same for each further value you add.